**Q: I was told only a Compliance Access Key can page through Claude's Activity Feed. True?**

Not quite. Both key types for Anthropic's Compliance API support the shared Activity Feed: a Compliance Access Key, which has scoped permissions, and an Admin API key. Either one can retrieve, filter, and paginate the feed at `GET /v1/compliance/activities`, provided the key carries the `read:compliance_activities` scope.

Order matters during setup. First enable the Compliance API for your organization, then create whichever key you've chosen.

Two platforms are exceptions. Organizations on Claude Platform on AWS or on Claude Models on Google Cloud (Anthropic managed) don't create these keys; they read the Activity Feed with the platform's own credentials and base URL (on Google Cloud, the base URL without the workspace).